**I set an organization announcement in Claude Desktop and nothing appears. What are the rules for the text?**

In Claude Desktop on 3P (since 5.1231.0), `organizationAnnouncement` shows nothing when its text is invalid or too long, and the log says why, so look there first. Two attributes are required:

- `title`: one line of plain text, up to 80 characters.
- `body`: Markdown, up to 1,000 characters. Paragraphs, bold, lists and links are supported, and anything else shows as plain text or is left out.

Write links as `[words](address)` with an `http` or `https` address.

```json
{
  "organizationAnnouncement": {
    "title": "Training session on Friday",
    "body": "Join us at **10:00**. [Sign up here](https://example.com/training)"
  }
}
```